**Claude Code: fixing a failing test**

Claude Code, Anthropic's coding agent, can find the root cause of a failing test when the cause isn't obvious. The developer names the test file and does not have to identify the faulty source file first:

```
> the tests in tests/auth.test.ts are failing, can you figure out why and fix them
```

Claude Code reads the test file, follows the code path through the modules under test, identifies the mismatch, and proposes an edit. Once the developer approves that change, it runs the test suite again to confirm the fix.